**When does a pending server tool actually execute?**

*Trying to understand the timing. A Claude API response gave me a `tool_use` for my own tool and a `server_tool_use` with no result. What triggers that second one, and where will its output land?*

Your follow-up request triggers it, provided Claude called the server tool directly. Server tools are the ones run for you, while client tools are the ones your code runs. Send a `user` message made up only of the client tools' `tool_result` blocks, and keep the `tools` array the same. The Claude API runs the pending server tool on that request, and the next response starts with the server tool's result block. Your parser should therefore expect that block first. Avoid adding text after the results, because the request would then fail with a 400 error.